**Server-side archiving of workflow run threads**

A workflow run in Claude Managed Agents (beta) is the server's execution of a workflow, a program written by the primary thread's agent, and it creates session threads of its own. Archiving those threads is the server's job. Your client has no need to call the archive endpoint for them, and it is unable to do so for as long as the run remains open. Such threads are recognizable in a thread listing because `workflow_run_id` is set on them and is `null` on all others.